**Writing a regression test that recognizes client-side compaction breaks**

A team testing its Python harness against the Claude API's preserved-thinking prefix check wants an assertion that catches this routine:

```python
history = summarize(messages[:-k]) + messages[-k:]
```

The prefix check, which models such as Claude Opus 5.5 run, verifies that the conversation before a replayed `thinking` block is unchanged. Here the newest turns survive verbatim while the turns before them are gone, so their thinking cannot verify without the `compact-2026-09-04` beta.

**A fragile assertion.** Each break has a `pattern` word, shared by the API's diagnosis header and the `prefix_diff.py` diff script, plus a `kind`. A test that expects one pattern word for this routine is unreliable, because the header's word depends on how much was removed. On different conversations the same code can report `tail_kept`, `compaction_summary`, or `unknown` with `kind=blocks_replaced`.

**A stable assertion.** Accept either kind, `blocks_removed` or `blocks_replaced`, and confirm the cause with the diff's attribution lines:

| Pattern | Kind | Diff line |
|---|---|---|
| `tail_kept` | `blocks_removed` | `messages[i..j] removed`, with `messages[0]` intact |
| `compaction_summary` | `blocks_replaced` | `messages[i..j] replaced by 1 message(s)` |

The first describes older turns removed, or replaced by a summary the record can't see, with the first message and newest turns kept. The second describes a shorter summary placed where the older turns stood, with the tail intact.

**Resolving the finding.** For either pattern, send `drop_block` (a `prefix_mismatch_behavior` mode) from the compaction onward, or strip the retained thinking as a recorded decision, never in the middle of a tool round. Measure the effect before settling. Simple compaction, which replays nothing older than the summary, is another fix. Under the beta, retained thinking does verify behind an on-demand compaction block.